# How the Claude Messages API Reports Specific Errors

The Create a Message endpoint of the Claude API (`POST /v1/messages`) can fail in two ways. Like any API method, it can return the general HTTP errors. It also has its own set of specific error codes, and each of these is delivered in the response body as the value of `error.details.error_code`.

The code matters because many different causes share HTTP status 400. Three errors about the request body itself illustrate this:

| Code | HTTP status | Meaning |
|---|---|---|
| `request_body_encoding_invalid` | 400 | The body is not valid for the `Content-Encoding` the request declares. |
| `request_body_encoding_unsupported` | 400 | The request's `Content-Encoding` is not supported. |
| `request_json_values_limit_exceeded` | 400 | The body holds more JSON values than the limit. |

For the third code, a "value" is any string, number, boolean, null, array or object, however deeply nested. Object keys are not counted. The fragment `[{"role": "user", "content": "Hello, Claude"}]` therefore contributes four values: one array, one object and two strings. The remedy is a request with fewer values.

## Streaming calls

A streaming call pairs an error code with its HTTP status only when the API rejects the request before the stream starts. After the stream has begun, the response status is already 200 and cannot describe a failure. An error that happens later travels through the stream and has no status of its own. A client identifies such an error by `error.details.error_code` when the error has one, and by `error.type` when it does not.